A travel-booking assistant on Claude Fable 5.2 occasionally fails with a 400 error because old code edits the system prompt mid-conversation. The proper fix is a week away, and the developer must decide what production does meanwhile.

The failure comes from the prefix check, which catches changes to `system`, `tools`, or earlier messages once thinking blocks are sent back. The Messages API setting `thinking.block_binding.prefix_mismatch_behavior` determines the outcome. `"error"`, the default, returns the 400 error and suits code where a mismatch can only mean a bug. `"drop_block"` discards the affected thinking blocks and continues without that reasoning; it requires `thinking-binding-controls-2026-08-01` in the `anthropic-beta` header.

For this team, `"drop_block"` serves as a stopgap until the edit is fixed. It shouldn't stay long term, because dropping blocks can raise output tokens. Monitor the 400 errors or the `input_transformations` entries.